Access to a Claude for Education account can be taken away when that becomes necessary. Because the account is associated with a university's partnership with Anthropic, it is managed from within the university's organization. The person able to remove a user's access is the organization's designated account and data manager, known as the Primary Owner.